Amara reviews code for a home goods retailer. The shopping assistant her team plans to ship runs through the Claude Code CLI, and she wants to know exactly which tools it is given and whether the CLI's own built-in tools come along.

For `shopping_agent_sdk` in Anthropic's `anthropics/commerce-agents` repository, the list is short and fixed. The file `shopping_tools.py` registers every contract in `shopping_agent.tools.registry` except `load_skill`, descriptions and schemas included, and executes each call through `ShoppingToolExecutor`. The options allow-list those tool names under this setting:

```python
permission_mode="dontAsk"
```

They mount no built-in tool besides `Skill`, the CLI tool that reads skill files. Amara's inventory is therefore the registry's tools minus `load_skill`, plus `Skill`.